**Runbook for rotating an organization-management key**

**Q:** Writing a runbook entry. What's the sequence for rotating the key our scripts use to manage our Anthropic organization?

**A:** That credential is an Admin API key, and the sequence is identical for both kinds: the Console Admin API key of a Claude Console organization and the Enterprise Admin API key of a Claude Enterprise organization. Put these three steps in the runbook, in this order:

1. Create a new key, using the creation steps for your kind of organization.
2. Switch the scripts to the new key and check that their calls succeed.
3. Delete the old key.

For step 3, note the location: Console keys are deleted in the Claude Console (`platform.claude.com`), and Enterprise keys in claude.ai.